**Q: How does `/wrap-up` in launch-your-agent sign off, and what should I take away from it?**

It ends on one short line. The `wrap-up` skill in anthropics/launch-your-agent has Claude use that line to tell the founder three things about their Claude Managed Agent. First, everything lives in their Console, at platform.claude.com → Managed Agents, in the workspace of the API key. Second, the folder recreates the agent anywhere, via `LAUNCH.md`. Third, they can rerun `/wrap-up` whenever they want a fresh picture. This closing line is the last of the skill's six output steps and follows the hygiene sweep.